Claude Opus 4.6 (`claude-opus-4-6`) supports 16 advisors when it acts as executor in the beta advisor tool, that is, as the model doing the task and consulting another for guidance. They are Claude Mythos and Fable 5.2, 5.1 and 5, Claude Opus 5.6, 5.5, 5, 4.8, 4.7 and 4.6, Claude Sonnet 5.6, 5.5 and 5, and Claude Haiku 5.5. Claude Sonnet 4.6 is not on the list.